**What do I get, Skill-wise, on a fresh Claude Code setup?**

Claude Code supports custom Agent Skills, meaning directories with a `SKILL.md` file that you write yourself, and the open-source Claude API skill comes bundled with it.

You do not get Anthropic's pre-built document Skills. The PowerPoint, Excel, Word and PDF Skills are not available in Claude Code. If you need those four, claude.ai and the Claude API both support them; on the API they are referenced by the `skill_id` values `pptx`, `xlsx`, `docx` and `pdf`. The full list of built-in commands and Skills that ship with Claude Code is at https://code.claude.com/docs/en/commands.